**D&B Hoovers in Claude: What the Connector Is For**

D&B Hoovers is a connector offered in the Claude marketplace. It brings D&B commercial intelligence directly into Claude, and its intended users are sales and revenue teams. The marketplace listing describes its job in three verbs: it helps those teams identify buying signals, prioritize them and act on them.

The approach rests on joining two kinds of information. One kind describes the businesses and people a seller might approach, which the listing calls company and contact intelligence. The other kind describes what is happening around them: buyer intent, website activity, trigger events, news and contextual business insights. According to the listing, combining the two lets Claude, working with D&B Hoovers data, help users understand three things:

1. Who to engage.
2. When to engage.
3. Why now.

Five kinds of work are named as what D&B Hoovers is built for. They are prospecting, account planning, sales research, revenue operations and solution engineering. For teams in these areas, the listing claims that the connector helps them "move from signal to insight to action faster," and it credits AI-powered workflows and trusted commercial intelligence for that result. The speed claim is the listing's own description of the product and comes without a figure attached.